**Reading the `messages.{i}.content.{j}` prefix**

*New to the Claude API. My 400 begins with `messages.3.content.0`, then complains about a 'fallback' tag. What are those numbers, and is my JSON broken?*

The numbers are a location: they fill in this pattern and point to one content block within one message of the history you sent.

```text
messages.{i}.content.{j}: Input tag 'fallback' found using 'type' does not match any of the expected tags: {tags}
```

At that spot is a `fallback` block, which comes from server-side fallback, the beta feature that retries refused requests on another model. The cause is a missing beta: the request carried the block without the `server-side-fallback` beta. Resend it with `server-side-fallback-2026-07-01`, and include the beta on all other requests of the conversation too.